**Effort or fast mode? Comparing two speed controls for Claude models**

Claude Platform offers two ways to speed up an application without changing models, and each one charges a different price.

| | Effort parameter | Fast mode |
| --- | --- | --- |
| What you gain | Speed and lower cost | Up to 2.5x higher output speed |
| What you give up | Intelligence | Money, through premium pricing |
| Where it works | Several Claude models | Supported models only |

**Tie the choice to your criteria.** Model selection rests on three questions: what features and capabilities the application needs, how quickly responses must arrive, and how much can be spent across development and production. Take a tutoring app whose answers feel slow. If its budget has room, fast mode is worth examining, provided that the model supports it. If the budget is tight and the task can tolerate less intelligence, effort addresses speed and cost together.

**How to tune effort.** Look up the recommended effort level for your model and begin there. Then move the level according to what your evals show; `xhigh` and `max` are among the available values. Tuning in this way often produces a better result than switching to another model.

**If a different model still looks necessary.** Compare candidates using the application's real prompts and data, and score three things:

1. Accuracy of the responses
2. Quality of the responses
3. Handling of edge cases

For the tutoring app, that could mean correct solutions, clear explanations, and sensible treatment of an ambiguous homework question.